**Worked Example: Revising an Enteroendocrine Cell Project**

The risk assessment skill in Anthropic's Bio-Research plugin (Skill 2 of scientific-problem-selection) illustrates its method with an scRNA-seq project on enteroendocrine cells. Risk is scored from 1, very likely to hold, to 5, very unlikely.

**Starting position.** Two assumptions score 5: "New cell types can be validated experimentally" at 24 months and "Knockout will yield biologically relevant phenotype" at 30 months. Two risk-5 assumptions at 24 months or later make a red flag.

**Step 1: reframe the question.** The aim is to trim critical assumptions through a change of scope without losing impact. New enteroendocrine cell types may not exist at all, so the project turns to better characterizing types that are known but incompletely understood. Risk drops from 5 to 3.

**Step 2: change the system.** The project looks for a biological system of similar scientific value and lower technical risk. It leaves intestinal epithelium, where genetic manipulation is hard, for liver, where easier options exist. The validation timeline shortens from 30 to 18 months.

**Step 3: add a complementary approach.** Spatial transcriptomics runs alongside scRNA-seq to de-risk the main assumption. It provides biogeographic context and confirms cell type existence sooner, with a checkpoint at 16 months.

**Fitting the steps to a revised plan.** Phase 8 of the skill names three options. Option A de-risks the current plan by reordering experiments so high-risk assumptions are tested early, adding complementary approaches and designing multiple-candidate strategies; step 3 belongs here. Option B reframes the project by adjusting scope while maintaining impact, changing biological system or modifying the technical approach, which covers steps 1 and 2. Option C is to pick a different project.